Anthropic Interviewer is the research survey tool that Anthropic runs on Claude Free, Pro and Max. For sessions completed on or after March 23, 2026, Anthropic may use two kinds of participant information for research and improvements: the responses that the person gave in the interview and the person's account information. This use is in addition to any publishing of research summaries or de-identified responses.